Your app adds a data-analysis feature, and Claude API calls charged to a customer's Claude organization start failing with a 400. One cause to check is whether those calls use billable code execution features, which a request that bills a customer can't use. This restriction is a rule of Linked billing, the beta customer-pays feature of Claude Platform OAuth. Resend such calls as ones that your organization pays for, unless Anthropic has limited your organization to billing customers, in which case paying yourself isn't an option.